# Questions and answers: using the `/plugin` panel when a Claude Code install stops

`/plugin` is a command typed inside a running Claude Code session, and it opens an interactive panel. Its **Discover** and **Installed** tabs settle several common install problems.

**My install says `not found in marketplace` and gives no hint about refreshing. What now?**
Suspect the name first. Go to **Discover** and copy the plugin's name from the list.

**I know a plugin's name but not which marketplace offers it. How do I find out?**
A marketplace is a catalog that Claude Code installs plugins from. List the ones you have, then browse **Discover** for the plugin:

```text
/plugin marketplace list
```

**Why did `/plugin install` answer `Plugin '<name>@<marketplace>' is already installed globally`?**
The plugin is installed at user scope or by managed settings, so every project already has it available and a new install would add nothing. The message drops `globally` when you typed the name without `@<marketplace>`.

**I reinstalled because I wanted to turn the plugin on or change its settings. Where do I do that?**
Use the **Installed** tab. It is the place to enable or disable a plugin, configure it, or change its scope.

**A plugin is installed in one project only. Will I hit the same refusal if I want it elsewhere?**
No. An install that exists only at project or local scope doesn't trigger the message, and Claude Code allows a user-scope install alongside it so that other projects get the plugin.